Extra latency on a Claude structured outputs request with a large JSON output schema can come from work done before the model starts. Rewording a `description` is enough to cause that work, as is any other schema change, and it may also recur when the schema is identical to one sent earlier. The step responsible is schema compilation by the Claude API.